`client.beta.files.upload` sends a local file to Claude Platform from the Ruby SDK. Its `file:` keyword accepts a `Pathname`, so the script loads that library first with `require "pathname"`. The method returns an object whose `id` is the file ID. That ID is the value a Claude Managed Agents session refers to when the file is mounted as one of the session's resources.

```ruby
require "pathname"

file = client.beta.files.upload(file: Pathname("data.csv"))
puts "File ID: #{file.id}"
```